A product manager for a mobile app notices that something in user behavior has shifted and wants to chart it, then poke at the chart until the cause becomes clearer. A single static picture would not be enough.

The Amplitude interactive connector in Claude fits this job. It was one of nine tools in Anthropic's January 26, 2026 launch of interactive connectors, which open inside a Claude conversation through MCP Apps. With Amplitude in Claude, he builds analytics charts, then explores trends and adjusts parameters interactively to uncover hidden insights. The chart lives in the conversation, so he does this without switching tabs. Interactive connectors are set up at claude.ai/directory by connecting apps under the "featured" section.